A consultant advises two clients in one week. The first sells an invoicing assistant that its customers use through Claude in Microsoft Foundry. The second runs a code-review service on Amazon Bedrock and wants Enterprise Frontier Safeguards (EFS). The consultant's usual advice, to enter the account ID in Anthropic's Verification Portal and create a linked cloud account, is wrong for both.

For the invoicing assistant, the client shouldn't link its Azure subscription itself. Because its own customers use Claude through its product on Foundry, the Anthropic account team links the client's Foundry organization instead.

For the code-review service, the link starts from AWS. That holds for EFS on Amazon Bedrock and also for zero data retention (ZDR) on Amazon Bedrock. These are the two cases where linking takes a different route.